A training coordinator at a call center gets a fresh group of hires so often that classroom sessions never catch up. Coinbase, the cryptocurrency exchange, has a similar rhythm and uses its Claude-powered agent assist tool, which supports human agents, to help. In Anthropic's case study, Coinbase Senior Engineering Manager Varsha Mahadevan said: "New agents join weekly and require proper training and familiarity with procedures. This Agent Assist chatbot streamlines onboarding by enabling them to query knowledge bases, offering multi-lingual support, and efficiently processing a wide range of unstructured text inputs." Those three capabilities are the mechanism Mahadevan credits. Anthropic's case study also says Coinbase's AI tools have sped up onboarding and increased support staff productivity.